At an auction marketplace, the engineer who runs the OAuth authorization server is asked to let a listing-review agent reach the catalog tools. No person signs in when the agent works, so he wants to know what his server would receive and whom it would name.

The answer on self-hosted Claude Managed Agents is a workload authorization grant, a beta feature. A grant is a JSON Web Token (JWT) with a short life, and the Managed Agents server is the party that signs it. The identity inside is the agent's and not a user's. The exchange has two moves:

1. The Managed Agents server signs a grant for the listing-review agent.
2. It trades that grant at the authorization server that protects the catalog MCP server, and gets an OAuth access token for that agent.